The Richpanel AI connector for Claude lets users see why Richpanel's AI did what it did on a customer conversation. According to Richpanel's Claude marketplace listing, the view covers three things: every tool the AI called on the conversation, what was approved or gated, and why the AI stopped. Richpanel is a helpdesk in which AI agents resolve customer conversations.